**Tried `List.of(doc, "Summarize this")` for a Claude message in Java, where `doc` is my PDF block. Not accepted. What goes in the list?**

Every item has to be a `ContentBlockParam`, the Claude Java SDK's wrapper for one piece of message content. Wrap the `DocumentBlockParam` with `ContentBlockParam.ofDocument(...)`. Turn the prompt into a `TextBlockParam` and wrap that with `ContentBlockParam.ofText(...)`. Then give the list to `.addUserMessageOfContentBlockParams(...)` on the request builder:

```java
import com.anthropic.models.messages.ContentBlockParam;
import com.anthropic.models.messages.TextBlockParam;

.addUserMessageOfContentBlockParams(List.of(
    ContentBlockParam.ofDocument(doc),
    ContentBlockParam.ofText(TextBlockParam.builder().text("Summarize this").build())))
```

The result is a single user message that carries the document and the instruction together. These types come from `com.anthropic.models.messages`, the package used with `client.messages()`.